**Q: I set up several recurring things with Claude Tag in a DM and have lost track. How do I see what's running and turn one off?**

Ask in the same direct message (DM). These recurring posts are called routines, and Claude Tag lists the ones you set up in that DM when you ask for them.

To change a routine, describe the change. For example, tell Claude what else the morning meeting prep notes should include. To stop a routine, name it, as in "Stop the Friday recap." Something like the morning prep notes keeps posting until you change or stop it, and you don't need an @-mention for these messages in a DM.